# Two engineers discuss end-customer ZDR for Claude on Amazon Bedrock

Priya had set up zero data retention (ZDR) for end customers, the businesses using her company's product, on Claude Platform. Tomás was asked to do the same on Amazon Bedrock.

**Tomás:** I planned to reuse your layout, one workspace for eligible customers and one for the rest.

**Priya:** That works where ZDR applies to a workspace: Claude Platform, Claude Platform on AWS, and Claude Models on Google Cloud (Anthropic managed). On Bedrock it applies to a whole AWS account, so you set it up per account.

**Tomás:** One account is already linked in the Verification Portal. Can it skip ahead?

**Priya:** No. If it lacks ZDR, it starts at **Request access in AWS** regardless of the link. The accounts that skip opting in are those where AWS already turned ZDR on. Ask our Anthropic account team which those are. For them, check eligibility, move all other traffic to an account without ZDR, and continue with **Check the models and set the retention mode**.

**Tomás:** Do we accept the terms again?

**Priya:** On Bedrock, not if we already accepted the version the portal shows. If we do have to accept, contact the account team first, as on any cloud platform, because they might need to set up access. Treat ZDR as off until they confirm it.

**Tomás:** And I check eligibility myself?

**Priya:** Unless Anthropic told us our end customers apply to Anthropic directly. Then you send each one an enrollment link and check for approval, and they're eligible only after Anthropic approves them.